**Server certificate renewal for MCP tunnels**

In a Docker Compose deployment of MCP tunnels for Claude Platform (research preview), the MCP proxy holds a server certificate for the inner TLS handshake, which Anthropic verifies against a registered certificate authority (CA). Watching that certificate's expiry date and renewing it in time is the operator's job.

The renewal method follows the install method, and either way the commands run from the `mcp-tunnel/` deployment directory.

Deployments with programmatic access have a `setup` service, which renews the certificate:

```bash
docker compose run --rm setup renew-cert --output=dir:/data
```

Arguments given on the command line take the place of the service's `command`, which holds the `init` arguments. The `entrypoint` stays, so the container executes `/setup renew-cert --output=dir:/data`. Adding `--renew-before=720h` turns the run into a no-op while more than 30 days of validity remain, and that makes fixed scheduling safe.

Manual deployments have no `setup` service. The operator signs a new server certificate with the existing CA and replaces `data/tls.crt`, setting `TUNNEL_DOMAIN` first in a fresh shell:

```bash
export TUNNEL_DOMAIN=YOUR_TUNNEL_DOMAIN_HERE
openssl req -new -key data/tls.key -out /tmp/server.csr \
  -subj "/CN=${TUNNEL_DOMAIN}"
openssl x509 -req -in /tmp/server.csr \
  -CA data/ca.crt -CAkey data/ca.key -CAcreateserial \
  -out data/tls.crt -days 90 \
  -extfile data/tls.ext
```

The CA registered in the Claude Console remains the same.

Neither path calls for a restart. The proxy polls the file named by `tls.cert_file` in its config and reloads it automatically.